Searching AWS CloudTrail turns up nothing for the engineer of a warehouse-inventory assistant on Claude Platform on AWS. She is looking for entries that show Anthropic employees viewing the assistant's messages, and a colleague plans the same hunt for their Google Cloud deployment.

She is searching in the wrong place. Claude Platform on AWS is covered by Access Transparency, which records such views as `anthropic_access` events, but the events are generated within the Compliance API and not in AWS CloudTrail. To read them, she signs in to the Claude Console from the AWS Console with the Admin role, turns on the **Compliance API** toggle and reads the Activity Feed. Her IAM policy must allow `UpdateComplianceSettings` and `ListComplianceActivities`. Claude Models on Google Cloud (Anthropic managed) is covered too, and its events in the Compliance API are read with Google Cloud credentials.